# Decision guide: can this Plugin be updated through Create Plugin Version?

Create Plugin Version (`POST /v1/organizations/plugins/{plugin_id}/versions`) is the Claude Plugins API call that uploads a new version of an organization-owned Plugin. Four questions settle whether it fits a given situation.

**What kind of organization is it?** The Plugins API as a whole is available to Claude Enterprise organizations only. A Claude Platform (Claude Console) organization cannot use it. Neither can an organization that has HIPAA readiness enabled. In those two cases the remaining questions do not apply.

**Where do the Plugin's versions come from?** Uploads are taken only by a Plugin in a `manual` marketplace. A Plugin that is synchronized from a repository gets its versions from that repository, so the repository is the place where its new versions originate.

| Plugin | Source of new versions |
|---|---|
| In a `manual` marketplace | Upload with Create Plugin Version |
| Synchronized from a repository | The repository |

**Which key will make the call?** The accepted credential is an Admin API key carrying the `write:plugins` scope. Confirm that the key has that scope before building automation around it.

**How many writes will the organization send?** The endpoint allows 60 requests per minute per organization. That allowance is not reserved for version uploads: all Plugins API requests that create, change, or delete something draw on the same 60. An organization planning to upload versions for 50 Plugins while another job deletes 20 items through the Plugins API would need 70 requests, which is more than one minute's allowance, so the work has to be spread over a longer period.